Yesterday Tomás added a permission to his sales team's calling app, and today he wonders whether anything else has to happen before the change counts. The Zoom plugin's Zoom Phone preflight runbook, in Anthropic's knowledge-work-plugins repository, covers this in its App and OAuth step: the app must be installed or re-authorized after scope changes. A scope is a permission that the app requests through OAuth, the authorization flow.

The same step gives four checks in total. The app type should be a General OAuth app for user/admin flows. The redirect URI and the allow list should be exact and current. The required Phone scopes should be added. Finally, the app should be installed or re-authorized once scopes change. Tomás has handled the scope itself, so he re-authorizes the app and then compares the redirect URI and allow list against the values now in use.